**Q: Quick check on the initiating-coverage report template: the stats block in the comps table uses quartiles and a median rather than a mean?**

Yes. In the report template of the initiating-coverage skill, from Anthropic's anthropics/financial-services repository, the statistical summary of the comparable companies table has five rows, and a mean is not among them. From top to bottom they are Max, 75th Percentile, Median, 25th Percentile and Min. Each row has a placeholder for market cap, the EV/Revenue and EV/EBITDA multiples, revenue growth and EBITDA margin.

After the table comes a step headed "Implied Valuation". It shows the calculation that applies the peer multiples to the covered company's own metrics.